**Does Claude care which textbook I use when it maps my syllabus?**

*I figured the topic list says it all, so I wasn't going to mention the book. Is that detail irrelevant?*

It is worth a sentence in your prompt. Claude can map a syllabus from nothing more than an attached topic list with week numbers, so the textbook isn't required. But part of what Claude offers is guidance on alternative orderings, meaning other common ways to sequence the same topics, and that guidance gets sharper once it knows the specific book you teach from. A macroeconomics instructor using Mankiw, for instance, should say so when attaching the syllabus and asking which topics depend on which.